**Q: My understanding is that Claude doesn't just build the widget; the widget can also call on Claude afterward. Have I got that correct?**

That's correct. Claude's Home Screen widgets, the custom phone widgets Anthropic announced in beta on December 14, 2026, can themselves use Claude. Anthropic's example is a widget that uses Claude to pull out what you need to know for a meeting. Claude therefore has two possible roles: it creates the widget from your description, and a finished widget can send requests to it. Those requests count toward your plan's usage limits, even when the Claude app is closed.